**`retry-after` in Claude Code gateway responses**

`retry-after` is the response header that sets the minimum time Claude Code waits before its next automatic retry. A gateway should return it as an integer number of seconds, not as an HTTP date. Large values have a special effect: outside `CLAUDE_CODE_RETRY_WATCHDOG` sessions, a value above 60 ends the retries, and Claude Code displays the error at once. With `retry-after: 30`, for example, Claude Code holds off for at least 30 seconds.